**Q: Each of our specialist agents has its own personality, and the teams are fond of them. If we use single-agent-loop-kit, I figured each persona carries over and keeps speaking in its own voice. Right?**

No. In Anthropic's single-agent-loop-kit, the main prompt owns voice once the system is a single agent loop. That is why the audit step has Claude flag persona and tone instructions as it reads each subagent's prompt and list them under "Prompt notes" in the plan for the fold step, where a subagent becomes a skill or tools in the main agent. The same audit step also says that having its own persona does not earn a subagent a separate context: "One agent should have one voice."